**IAM OIDC identity provider for Claude Tag**

The IAM OpenID Connect (OIDC) identity provider for a Claude Tag AWS role connection is created in the AWS account that owns the role. Give it the provider URL `https://identity.anthropic.com/agents` and the audience `sts.amazonaws.com`. A certificate thumbprint is unnecessary, because AWS checks the provider's certificate on its own. The `/agents` path is required: with the bare hostname or a different path, every later sign-in fails with an invalid-token or provider error from AWS.